**Why Claude Fable 5.1 reasoning disappears after a switch to Claude Opus 5.5**

A developer who moves a Claude API conversation from Claude Fable 5.1 to Claude Opus 5.5 will find the earlier `thinking` blocks dropped as `model_binding_mismatch`, the reason used when the current model cannot read a block. Fable and Mythos blocks fall outside what the target model accepts, which makes this switch a downgrade. Reasoning does carry over when the conversation comes from Claude Sonnet 5.5, Claude Haiku 5.5, Claude Opus 5 or an earlier Opus, Sonnet or Haiku model, since those are the producers Claude Opus 5.5 reads.